New instructions for the release channel never reached Slack at a drone mapping company. The deploy log shows one line for that channel, `runner_pool_restricted`, and the developer had assumed that only the environment part of the update was skipped.

The Claude Tag API, a beta for Claude Enterprise organizations only, uses `runner_pool_restricted` when it refuses an environment because of a restricted runner pool. Only some members may use such a pool, and an organization owner chooses it in claude.ai. When the API rejects one setting for a channel or workspace, it stores none of them, so the instructions were dropped too.

The sync job should respond in two steps: resend the other settings without the environment, then report the environment difference to an organization owner. Clearing is no way around it, since a request that clears a stored restricted runner pool returns `400`.